**Q: I want the agent in the Linear × Claude Managed Agents quickstart to take actions through Linear or GitHub MCP. I assume everything, credential included, goes in the agent's markdown file?**

Only part of it goes there. The MCP tools extension in `managed-agents/linear` of anthropics/claude-quickstarts lets the agent act, not only reply, and its setup has three pieces. First, add `mcp_servers` and `mcp_toolset` to the agent definition, `agents/linear-assistant.md`. Second, create a separate vault file for the credential, `vaults/<name>.yaml`, which the `ant` CLI's `ant apply` command manages from ant 1.34. Third, pass `vault_ids` on the session. Once applied, the vault is recorded in `claude-lock.json` like any other new resource, and its ID is read in `src/resources.ts`.